`CLAUDE_CODE_MAX_RETRIES`, a Claude Code environment variable for the retry count, was changed in version 2.1.186 to cap at 15. For unattended sessions, that release advised using `CLAUDE_CODE_RETRY_WATCHDOG` instead. A later release, 2.1.199, made `CLAUDE_CODE_RETRY_WATCHDOG` lift this cap of 15 and raise the default retry count for non-capacity transient errors to 300.